Listing an OAuth authorization server for workload authorization grants lets a self-hosted Claude Managed Agents server connect to it, but the token endpoint that it names is reached only on an approved host. An identical rule covers the token endpoints that refresh `mcp_oauth` vault credentials. Neither kind of endpoint is contacted unless its host is in `mcp.allowed_hostnames`. Alongside these, the server connects to the MCP servers that you allow and to the Git hosts that you allow for session repositories.